An unbound view of the PD-L1 design construct requires a structure of the human IgV domain, the part that binds PD-1, with no partner attached. For this the Binder Gauntlet sample (anthropics/life-sciences) uses PDB 5C3T. Seeing which portion of the face is covered by a therapeutic antibody is an optional extra, provided by a complex of PD-L1 with the Fab of an approved anti-PD-L1 antibody. That complex is PDB 5X8L.